**My imported MCP server starts fine in Claude Desktop on the new computer. Can I skip filling in its environment variables?**

Check them anyway. A Claude Desktop on third-party (3P) export blanks the values of the environment variables for local MCP servers. Two things can follow until you enter them. The server might fail to work, which you would notice. It might also run without a limit that you had set through one of those variables, so a successful start doesn't prove it is configured as before.

You don't have to reconstruct the values from memory, because the same config file on the old device still has them. Quit Claude Desktop before editing the new device's file, as the open app can overwrite your changes.